**In my streaming UI on the Claude Agent SDK, `message_stop` fires several times per task. What tells me the agent is completely finished?**

The result message does. A multi-step task streams more events after each tool executes, so the stream events alone don't mark the end of the work. Add a second branch to your `query()` loop beside the stream event branch. In Python, import `ResultMessage` from `claude_agent_sdk` and test `isinstance(message, ResultMessage)`. In TypeScript, test `message.type === "result"`.

```python
from claude_agent_sdk import query, ClaudeAgentOptions, ResultMessage
from claude_agent_sdk.types import StreamEvent
import asyncio


async def main():
    options = ClaudeAgentOptions(include_partial_messages=True)
    async for message in query(prompt="Find all TODO comments in the codebase", options=options):
        if isinstance(message, StreamEvent):
            print(message.event.get("type"))
        elif isinstance(message, ResultMessage):
            print("\n\n--- Complete ---")


asyncio.run(main())
```